Financial data providers like LSEG and Morningstar are not the only things an investment firm can connect to Claude. Other connectors reach Snowflake, Databricks, and the firm's own systems. According to Chapter 16 of Anthropic's guide "The AI investment firm," those links are made through the Model Context Protocol, abbreviated MCP.